Owen's company keeps its frontend and its backend in two separate repositories. While discussing a bug in a frontend issue, he wonders whether the assistant he tags there could also go and patch the backend.

With Claude Code Action, it cannot. The action's documentation says Claude has access only to the repository and the pull request or issue context in which it was triggered, and it lists executing commands outside that context among the things Claude cannot do. A request made in the frontend repository gives Claude that repository and that issue to work with. The backend lies outside that context, so for that fix Owen would need to trigger the action from an issue or pull request in the backend repository itself.